Long campaigns in a text-adventure game produce very long chats. To keep them tidy, the developer wrote a helper that goes back and shortens old player messages before each new request, while still sending back the model's earlier reasoning. The helper was written for Claude Haiku 4.5, and the game is moving to Claude Haiku 5.5.

The helper clashes with preserved thinking on Claude Haiku 5.5. Thinking blocks are the parts of a response that hold the model's reasoning, and an app replays them when it includes them in later requests. On Claude Haiku 5.5, editing earlier turns of the conversation invalidates those replayed thinking blocks. This is a breaking change for code written for Claude Haiku 4.5.

To keep replayed thinking valid, the developer retires the shortening step, leaves past turns exactly as they were sent, and adds new turns at the end.